A city library system's internal tool labels Claude projects by branch, and its log records only the status number of each failure. The developer wants each line to give a reason, and needs to know where a response keeps it.

The Admin API for project tags (beta) returns errors in the standard error shape. Many `400` and `403` errors state the cause in `error.details.error_code`:

```json
{
  "type": "error",
  "error": {
    "type": "invalid_request_error",
    "message": "tags: every key must name a tag key defined in claude.ai's settings",
    "details": {
      "error_code": "unknown_tag_key"
    }
  },
  "request_id": "req_018EeWyXxfu5pfWkrYcMdjWG"
}
```

The logger can record that code, here `unknown_tag_key`. It must check first that `details` exists, because most other errors, `404` errors included, have no `details` object. Some `400` and `403` errors also arrive without a code, and for those the logger can fall back to the status.